After an offer letter has been reviewed, someone has to choose what happens next, and Anthropic's employment-legal plugin leaves that choice to the lawyer. Claude is told to close every review by laying out the options as a next-steps decision tree, following the `## Outputs` section of the plugin's CLAUDE.md. "The tree is the output; the lawyer picks," the instruction reads. It belongs to the `/hiring-review` skill in the claude-for-legal repository on GitHub.